**Inline control and retrospective retrieval in Claude Enterprise**

An oversight tool can be understood by asking two things about it: at what moment it operates, and which party starts the exchange. Claude Enterprise organizations have two features for their security, legal, and compliance teams, and the features give opposite answers to both questions.

*Inference hooks* operate inline. The organization, or its security vendor, runs an HTTPS service called an AI security server. After a governed request leaves the user's client and before the model runs, Anthropic sends an HTTPS `POST` to that server and waits for a verdict. A governed request is an inference request behind a user's conversation or session. The verdict is either allow or deny, and it is returned in real time for each governed request and for each covered file, meaning an upload that falls within the scope of file checks, a beta feature. A denied request never reaches the model.

The *Compliance API* operates once events have already happened. Here the organization starts the exchange: it calls Anthropic's API and pulls records for audit and export.

The difference in direction decides what an engineering team has to build. Inference hooks cannot work until there is a server endpoint for Anthropic to call, so the team builds something that receives requests and answers within the verdict timeout, which is 5 seconds by default. A Compliance API integration is client code that belongs to the organization and sends requests to Anthropic.

One audience can therefore use both features for separate moments, the one before inference and the one after it. Inference hooks are limited to Claude Enterprise organizations. Claude Platform organizations, which have API access through the Platform, are out of scope, and the feature is not available on Amazon Bedrock or Google Cloud.